To prevent duplicate connections and tool sets, Claude Code 2.1.71 started skipping any plugin-provided MCP server that matches a manually configured one by command or URL, and it lists those suppressions in the `/plugin` menu. To keep one user's uninstall from affecting teammates, that version left `.claude/settings.json` unmodified and disabled project-scoped plugins in `.claude/settings.local.json`. The command whose behavior changed in this way is `/plugin uninstall`.